**Measuring how many tokens a trimmed prompt saves**

To learn whether shortening a system prompt or tool list actually shrank a Claude API request, count its input tokens before and after the edit and subtract. Anthropic's Python SDK does the counting with `client.messages.count_tokens`, whose result carries the figure in `input_tokens`. In this example `SYSTEM_PROMPT` is the original prompt, `SYSTEM_LEAN` the trimmed one, and `messages` the shared conversation:

```python
before = client.messages.count_tokens(model=MODEL, system=SYSTEM_PROMPT, tools=TOOLS, messages=messages)
after = client.messages.count_tokens(model=MODEL, system=SYSTEM_LEAN, tools=TOOLS, messages=messages)
print(before.input_tokens - after.input_tokens)
```